A video editing service lets Claude launch transcoding jobs, each of which spawns an encoder as a separate process. One job hangs for hours, and after the app shuts down, leftover encoders are still using the CPU.

The service relies on async tools on the Claude Messages API: a slow call receives a running result at once and a final result when the work is done. Your application runs that work, so two safeguards fall to your code. First, put a time limit on slow work so that every call ends. Second, verify that the cleanup code that runs when the loop stops can actually halt the work, child processes included.

Anthropic's async tool loop tutorial uses a Python stand-in that sleeps for 10 seconds, and its cleanup calls `stop.set()` and `executor.shutdown(wait=False, cancel_futures=True)`. After swapping in real transcoding, check that the cleanup also reaches the encoder processes.